**Creating nested Salesforce records, or running separate transactions, in one call**

A parent record and its children can be inserted into Salesforce with one request, as long as the total stays within 200 records and 5 levels. The records go in `records[]`, carry `attributes.referenceId`, and hold their children in nested relationship arrays; the endpoint is `POST /composite/tree/{type}`. A different need, several composite graphs sent together with a separate transaction for each, is met by `POST /composite/graph`. The Salesforce plugin's API reference in Anthropic's claude-tag-plugins repository describes both calls.